**Upkeep checklist for a service that depends on a Claude API beta**

Betas on the Claude API are experimental features, and one may be deprecated, removed, or changed in breaking ways with notice. This checklist assumes a Python service that uses the context editing beta:

```python
client = Anthropic()

response = client.beta.messages.create(
    model="claude-opus-5-6",
    max_tokens=1024,
    messages=[{"role": "user", "content": "Hello, Claude"}],
    betas=["context-management-2025-06-27"],
)
```

The SDK turns the `betas` list into the `anthropic-beta` header.

**Before shipping**

- Paste each string in `betas` from the feature's own documentation. Context editing shows why: its beta name starts with `context-management`, which nobody would derive from the feature's title. The `feature-name-YYYY-MM-DD` pattern is only typical, and an invalid name is refused with a `400`.

**While it runs**

- Have someone read the Claude Platform release notes regularly. Updates to beta features appear there.

**If calls start failing with "Unexpected value(s)"**

- Follow the two suggestions in the error message. One is to consult the documentation at platform.claude.com/docs and compare the name. The other is to try again without the `anthropic-beta` header, which in this code means leaving out the `betas` argument and doing without context editing.
- Remember that a correct name is also refused when the organization lacks access to that beta.
- Check the release notes for a change to the beta.

**If production is affected**

- Contact support at https://support.claude.com/, the channel for help with production issues.